**Q: How does Claude Code find the pieces of my plugin? I'm guessing that once I set a custom path in `plugin.json`, it stops looking in the default folder.**

That guess is mistaken: custom paths in `plugin.json` supplement the default directories and do not replace them. The plugin-structure skill in Anthropic's plugin-dev plugin describes auto-discovery in six parts. Claude Code does the following:

1. Reads `.claude-plugin/plugin.json`, the manifest, when the plugin is enabled.
2. Scans `commands/` for `.md` files.
3. Scans `agents/` for `.md` files.
4. Scans `skills/` for subdirectories containing `SKILL.md`.
5. Loads hooks from `hooks/hooks.json` or the manifest.
6. Loads MCP servers from `.mcp.json` or the manifest.

With a custom path set, components in both the default directory and the custom location will load.